**Q: My primary endpoint is mean change from baseline in systolic blood pressure. What model will the clinical-trial-protocol skill put in the analysis plan?**

A mean change is a continuous endpoint, and for those Anthropic's clinical-trial-protocol skill (anthropics/life-sciences) specifies ANCOVA, or analysis of covariance, in Section 9.4.2. The model has this form:

```
Y = Treatment + Baseline_Value + Age + Sex + [Stratification_Factors] + Error
```

Besides treatment, it includes the baseline value, age, sex and a placeholder for the study's stratification factors. The plan reports least squares means, the treatment effect as a difference, a 95% confidence interval, a two-sided p-value and the effect size.